# Cobrowsing with the Zoom Cobrowse SDK: Basic Concepts

Anthropic's knowledge-work-plugins repository on GitHub has a partner-built folder, and one of its entries is the Zoom plugin, a Claude plugin for planning, building and debugging Zoom integrations. Among its skills is cobrowse-sdk, whose get-started guide takes a developer from obtaining credentials to running a first cobrowse session. The guide builds a customer-initiated session, which it describes as the most common pattern.

The Zoom Cobrowse SDK is a feature of the Zoom Video SDK and is not a separate product. A developer needs two things before starting: a Zoom Workplace account with SDK Universal Credit, and a Video SDK app in Zoom Marketplace.

Every cobrowse session has two roles. The customer, identified by `role_type=1`, integrates the SDK into their website. The agent, identified by `role_type=2`, interacts with the customer through an embedded iframe.

Each role authenticates with a JSON Web Token (JWT). Customer and agent tokens carry an identical header:

```json
{
  "alg": "HS256",
  "typ": "JWT"
}
```

Their payloads differ by role, with `role_type` set to 1 in a customer token and 2 in an agent token.

The agent also uses a PIN, and the guide labels its instruction on this point a "Critical PIN Rule". The PIN that agents should use comes from the customer SDK event `pincode_updated`. Provisional PIN values from backend or session placeholders should not be shown or relied on. The interface should display one explicit value, for example under the label "Support PIN", and pass only that value to the agent flow.